Customers of a furniture retailer ask an agent where their delivery is, and the answer lives behind a freight carrier's API that needs a service-account credential. The agent runs on Claude Managed Agents in a self-hosted sandbox, where vault `environment_variable` credentials are not yet supported.

The retailer can move the authenticated call to its own side:

1. Declare a custom tool on the agent, for example a shipment lookup.
2. Watch the session's SSE stream in the orchestrator, which is the retailer's process that reads those events.
3. When the agent emits an allowed `agent.custom_tool_use`, have the orchestrator call the carrier with its own credentials.
4. Send the answer back as a `user.custom_tool_result` event.

The agent's container never sees the credential, whether it is an API key, a token or a service-account credential. In a cloud environment, check first whether a vault `environment_variable` credential fits.